An app may need a list of values to offer as autocomplete suggestions in its UI, or it may need content to add to a prompt as extra context. Both jobs consist of application code pulling in data on its own initiative. The Model Context Protocol (MCP) server primitive that covers these two uses is the resource, which is app-controlled.